A `text` rubric on a Claude Managed Agents `user.define_outcome` event holds the criteria that the harness grades each iteration against. Its content can be a Markdown list of checkable items. The Python starter below is for a competitor-pricing report, is meant to be tuned, and is passed as `{"type": "text", "content": STARTER_RUBRIC}`.

```python
STARTER_RUBRIC = """# Report rubric - starter, tune the criteria
- Output is a single `report.md` in /mnt/session/outputs/
- Every claim cites a source URL
- Includes a summary table with one row per competitor
- Prices are current as of the run date and each row says where it was read from
- No placeholder text, TODOs, or empty sections remain
"""
```